Plain text meant for an agent gets wrapped in layers before the Go SDK sends it to a Claude Managed Agents session (beta). Innermost is the string, stored in `Text` on `anthropic.BetaManagedAgentsTextBlockParam`. That block is assigned to `OfText` inside the `Content` slice, and the slice belongs to `anthropic.BetaManagedAgentsUserMessageEventParams`. The outermost layer is the event in `BetaSessionEventSendParams.Events`, where the variant that marks it as a user message is `OfUserMessage`.

```go
event := anthropic.BetaManagedAgentsEventParamsUnion{
    OfUserMessage: &anthropic.BetaManagedAgentsUserMessageEventParams{
        Content: []anthropic.BetaManagedAgentsUserMessageEventParamsContentUnion{{
            OfText: &anthropic.BetaManagedAgentsTextBlockParam{Text: "List the failing tests"},
        }},
    },
}
_, err = client.Beta.Sessions.Events.Send(ctx, session.ID, anthropic.BetaSessionEventSendParams{
    Events: []anthropic.BetaManagedAgentsEventParamsUnion{event},
})
```